Amazon Bedrock (bedrock-runtime) lists Claude's PDF support under a single API, the Messages API, where it is available for all models and limited to base64 sources, meaning PDF data encoded into the request. Claude Models on Google Cloud (Google managed) has exactly the same listing. Managed Agents does not appear in the PDF availability of either platform, which sets Amazon Bedrock (bedrock-runtime) apart from Amazon Bedrock, where Managed Agents is listed.